End-user authentication in a product that hosts Claude Code uses each user's own credential, unless Anthropic and the hosting customer have mutually agreed otherwise. Three kinds qualify: the user's Anthropic API key, the user's Claude subscription plan credentials, or the user's credential for a third-party inference provider (Amazon Bedrock, Google Cloud's Agent Platform, Microsoft Foundry). Billing goes directly to the end user, under that user's own agreement with Anthropic or, for a third-party provider, with that provider.